How small can the diff be? A developer of a trivia-night question generator asks this about `claude_client.py`, a file that routes Claude traffic through a proxy and uses `httpx` for nothing else.

When a module's only use of `httpx` is the `anthropic` Python SDK, the 1.x upgrade touches one line. SDK 1.x expects objects from `httpx2`, the API-compatible fork, and aliasing the import makes every existing `httpx.` reference point there. `import httpx` becomes `import httpx2 as httpx`:

```python
import httpx2 as httpx
from anthropic import Anthropic, DefaultHttpxClient

client = Anthropic(
    timeout=httpx.Timeout(60.0, connect=5.0),
    http_client=DefaultHttpxClient(proxy="http://proxy.example", transport=httpx.HTTPTransport(retries=1)),
)
```

Everything below the first line is identical to the 0.x code. A module that also calls other services with `httpx` is handled differently: it imports both packages and switches only the SDK-bound objects.